The Creative Value Lens is the first analytical tool in the Claude Academy course "AI Fluency for Creative Work." It gives creators vocabulary for what their work is for. Learners pick it up in the second lesson, directly after the welcome lesson. Like the other tools that the course adds in stages, it is meant to be used on the learner's own creative work.